**I have a handful of clips sitting in MegaScenes and want them as one file. Is there a Claude plugin that stitches them together?**

Yes. Video Merger, a plugin listed in the Claude marketplace, joins videos that are already in your MegaScenes library into a single MP4 file. It takes between 2 and 10 videos per merge, so a handful of clips fits within its range. You choose the order in which they appear, and each video can optionally be trimmed, which lets you cut one clip down while leaving another at full length. The one condition to keep in mind is the starting point: the videos being joined have to be in your MegaScenes library already.